The Usage and Cost Analytics API is how a Claude Console organization breaks down its cost, with the workspace as the unit of the breakdown. Project tags play the classifying role for a different kind of organization. That beta feature, which puts labels such as `cost_code` set to `CC-4410` on claude.ai projects, is for Claude Enterprise organizations, so a Claude Console organization uses the workspace breakdown instead.